**How does the Operations plugin's compliance skill sum up SOC 2?**

The compliance-tracking skill in Anthropic's Operations plugin (repository anthropics/knowledge-work-plugins) describes SOC 2 as a framework focused on service organizations. It gives five key requirements: security, availability, processing integrity, confidentiality and privacy. SOC 2 is the first row in the skill's table of common frameworks, ahead of ISO 27001, GDPR, HIPAA and PCI DSS, and its list of five requirements is the longest in that table. "SOC 2" is also one of the phrases that the skill's description names as a trigger.